**Q: I heard Claude Opus 5.6 is too brief for serious writing, so everyone should add a "be complete" prompt. True?**

Only in part. Claude Opus 5.6 does write more concisely than Claude Opus 5.5, but it is too terse only in rare cases, such as detailed legal review.

Anthropic offers system prompt text for those cases, which tells the model not to set itself a length target and not to leave points out. In testing, it made legal work more complete. It also made responses to legal and research tasks 25–35 percent longer and 15–25 percent more expensive.

For that reason, don't include it by default. Add it when you see written work missing detail that you need.